**New to this. Where in the workspace rate limits response do I find the actual numbers, like requests per minute?**

Look inside the `limits` array of each WorkspaceRateLimit entry that the Claude API's List Workspace Rate Limits endpoint returns. Each item in `limits` describes one limiter and has four fields. The `type` field names the limiter type, for example `requests_per_minute` or `input_tokens_per_minute_cache_aware`. The `value` field is the workspace's number for that limiter type. `org_limit` gives the organization-level number for reference, or `null` if the organization has none configured, and `source` says where `value` comes from. By default you will see only limiter types the workspace overrides; request `include_inherited=true` to list the inherited ones too.